**Q: I've been designing my Claude API agent on the assumption that it has to get every tool it might ever use on turn one, since changing the list later would cost me my caching savings. Is that still necessary?**

Not with the mid-conversation tool changes beta, announced on July 24, 2026. Anthropic's changelog entry says, "A conversation's tool list no longer has to stay fixed." According to Anthropic, the prompt cache stays intact when tools are added or removed between turns. An agent can therefore pick up a tool at the point where a task needs it and still keep the savings that caching provides.